**Q: Memory, compaction, tool clearing: for a long-running Claude agent these are rival options and I just pick one, right?**

They aren't mutually exclusive. The Claude Cookbook (platform.claude.com/cookbook) treats all three as context engineering strategies for long-running agents, and one recipe covers combining them. It's titled "Context engineering: memory, compaction, and tool clearing", written by Isabella He and dated March 2026. The recipe compares the strategies and answers three questions about them: when each one applies, what it costs, and how they compose. Use it to decide which strategy suits your agent, and whether your agent needs more than one of them working together.